A developer at a marketing agency is building an internal catalog page where colleagues browse the team's skills, see each one's version history and open a version's content. He expects to need a separate permission for every level of detail.

Two read-only IAM permissions cover the whole page on Claude Models on Google Cloud (Anthropic managed). `skills.list` authorizes `GET /v1/skills`, which fills the index. `skills.get` authorizes four routes for a single skill:

- `GET /v1/skills/{skill_id}`
- `GET /v1/skills/{skill_id}/versions`
- `GET /v1/skills/{skill_id}/versions/{version}`
- `GET /v1/skills/{skill_id}/versions/{version}/content`

Listing one skill's versions belongs to `skills.get`, even though the call returns a list. The predefined roles `roles/claude.admin`, `roles/claude.user` and `roles/claude.viewer` each hold both permissions. Since the catalog only reads, he grants its backend `roles/claude.viewer` on the Google Cloud project.